A freelance developer, Tomás, has watched his client's project notes for Claude grow to several screens. Whenever he considers a new line, he wonders what single test should decide whether it stays.

The CLAUDE.md Update Guidelines supply one. They belong to the claude-md-improver skill in Anthropic's CLAUDE.md Management plugin, which helps maintain CLAUDE.md files, a project's memory for later Claude sessions. The core principle reads: "Only add information that will genuinely help future Claude sessions. The context window is precious - every line must earn its place."

The reason given is the value of space in the context window. So Tomás asks of each candidate line whether a future Claude session would actually be helped by it. A line that passes goes into CLAUDE.md, and a line that fails stays out.